To see who obtained or renewed a Claude apps gateway session and from which address, read the audit events that hold `sub`, `email`, `client_ip`, and the result: successful `session.mint` and `session.refresh` events. The gateway's audit stream also includes `config.load`, four device events (`device.authorize`, `device.verify`, `device.callback`, `device.token`), `auth.denied`, `access.denied`, `access.public_client`, `inference`, `managed.serve`, `desktop_bootstrap.serve`, `desktop_bootstrap.denied`, `spend.blocked`, and the admin events `admin.denied`, `admin.limit.upsert`, and `admin.limit.delete`.